One project can run in several places, and each place points to its own Claude API credential. Its iOS or macOS app authenticates with App Attest. A server or cluster with an identity provider (a service that issues workloads a signed token saying what they are) uses Workload Identity Federation, as do its CI jobs. Where a server has no identity provider, or a tool asks for a key, the choice is a Developer API key. Work on the developer's own computer goes through CLI sign-in.